A landscape contractor keeps a notebook full of doubts about his business idea and doesn't know which to tackle first. Anthropic's Founder's Playbook, a guide to building an AI-native startup, gives an order. It frames the Idea stage, the research phase before building, as four questions that a founder answers in roughly this sequence:

1. "Is this problem real, specific, and frequent enough to build around?"
2. "Who exactly has it, and is that a market?"
3. "Is anyone else solving it, and if so, how and how well?"
4. "What would a solution actually need to do in order to solve this problem, and does my idea do that?"

The contractor would begin with the problem and reach his own idea last. According to the Playbook, the four results add up to answer one ultimate question: "Is this worth building?"